Two Ruby classes are finished, one fetching weather alerts and one fetching forecasts, and Ingrid can't see how an AI application would ever find them. Nothing in her file ties them together yet.

What's missing is the server object of the Model Context Protocol (MCP) Ruby SDK. `MCP::Server.new` creates it from a name, a version, the tool classes and the capabilities:

```ruby
server = MCP::Server.new(
  name: "weather",
  version: "1.0.0",
  tools: [GetAlerts, GetForecast],
  capabilities: { tools: {} }
)
```

Here `GetAlerts` and `GetForecast` are Ingrid's classes, both subclasses of `MCP::Tool`, and the array lists the classes themselves. The `capabilities` value tells clients what the server offers, which in this case is tools only. To start it, she then passes `server` to `MCP::Server::Transports::StdioTransport.new` and calls `open` on the result.